**Q: Our incoming messages vary a lot, and one big prompt is trying to cover all of them. Is there a pattern for giving each kind its own treatment?**

Yes, it's called routing. In Anthropic's Claude Cookbook notebook "Basic workflows" from December 2024, routing means choosing a specialized LLM path dynamically, according to the characteristics of each input. You write a dedicated prompt for each category, and the workflow decides at run time which one applies.

Customer support ticket handling is the example the notebook uses. Its Python `route` function asks an LLM which support team fits the ticket and then processes the ticket with that team's prompt. The function is sample code to teach the concept, and the pattern costs you money or latency in exchange for potentially better results.